# One semantic search, traced over HTTP with Voyage AI

Anthropic does not offer its own embedding model, so a Claude application that retrieves passages for RAG (retrieval-augmented generation) needs an outside provider. Voyage AI by MongoDB is one. An embedding is a numeric vector that represents a text's meaning. This trace follows a gardening help site that uses `voyage-4` through the Atlas Embedding and Reranking API, with an Atlas model API key stored in `VOYAGE_API_KEY`.

**Stage 1: the articles go in.** Each article is sent with `"input_type": "document"`. Voyage AI places `"Represent the document for retrieval: "` ahead of it, so "Water tomato plants at the base." is embedded as "Represent the document for retrieval: Water tomato plants at the base."

**Stage 2: a visitor asks something.**

```bash
curl https://ai.mongodb.com/v1/embeddings \
  -H "Content-Type: application/json" \
  -H "Authorization: Bearer $VOYAGE_API_KEY" \
  -d '{
    "input": ["How should I water tomatoes?"],
    "model": "voyage-4",
    "input_type": "query"
  }'
```

The request carries the bare question. Because of `"query"`, the text that gets embedded starts with `"Represent the query for retrieving supporting documents: "`. An Atlas key that is scoped to a geography uses that geography's endpoint in place of `ai.mongodb.com`.

Both stages name an `input_type`, and every retrieval task should do so. Leaving it out or setting it to `None` is the thing to avoid, since marking text as query or document can yield better dense vectors and better retrieval.

**Stage 3: the vectors are compared.** Voyage AI normalizes embeddings to length 1. The site may score with dot product, cosine similarity or Euclidean distance and will see the articles in the same order each time. Dot product equals cosine similarity on such vectors and is quicker to compute.